**Claude Models on Google Cloud (Anthropic managed): where does the encryption key go?**

*I'd also like to know whether Google's key service is limited to that one product.*

Create it in Google Cloud KMS. Claude Models on Google Cloud (Anthropic managed) uses Google Cloud KMS keys for customer-managed encryption keys (CMEK), the optional feature in which Anthropic encrypts certain stored data with a key that you hold.

Google Cloud KMS isn't restricted to that product. It supports CMEK for three: Claude Platform, Claude Enterprise, and Claude Models on Google Cloud (Anthropic managed). To set up CMEK on the Google Cloud product, you need the Claude Admin role, `roles/claude.admin`.